**`memory_20250818`**

`memory_20250818` is the identifier of the memory tool on the Claude API, which lets an agent keep notes outside the context window. The tool is standalone and needs no beta header. It also has no token threshold: the model triggers it by making a tool call. This sets it apart from compaction and tool-result clearing, both of which require a beta header and fire server-side on token count.